A "days until your allowance refills" widget on a Sydney law firm's intranet counts down to local midnight at month's end, and lawyers notice that their Claude spend does not clear when it hits zero.

The widget should follow the `period` field of the Spend Limits API, which is available to Claude Enterprise organizations only. `period` is the recurring window over which a spend limit is enforced and spend resets. The only supported value is `monthly`, and monthly spend resets at 00:00 UTC on the first of each calendar month, so the countdown should target that UTC instant.

If the widget caches limits, it can key them on scope and period together, because a spend limit is identified by its `(scope, period)` pair. It should also treat `period` as an open set and handle an unfamiliar value without crashing.